**Slack's Manage apps page and Claude permissions**

**Manage apps** in Slack lists the permissions that the Claude app requests. It does not list the permissions that the workspace has granted. When troubleshooting a Claude Tag permission error, finding the missing permission on that page is therefore no evidence that it has been approved. The grant takes place on Slack's consent screen, which appears when a workspace admin reinstalls the app with **Add to Slack**.